**Q: During upkeep with the single-agent-loop-kit, I've got several prompt edits, a skill to remove and a tool description to rewrite. How do I ship these?**

Gather the round into one change. Anthropic's single-agent-loop-kit points out in its upkeep step that editing the system prompt, removing a skill or rewriting a tool description each changes what every task sees. A round of such edits is therefore handled as a single change with three parts. It gets its own variant. That variant is compared with the last variant you kept. And there is a check-in on either side of the run: the size of the run before it, and a decision to keep, fix or revert after it.